Speed was the reason a Ruby developer launched all of Claude's web actions in parallel threads. The product, a tee-time finder for golfers running on Claude Sonnet 5.6, now sometimes types a date before the page has opened, and actions that time out get no reply.

Both habits break the rules for handling browser use calls by hand on the Claude API. With `{"type": "browser_toolset_20260801"}` in `tools`, Claude often sends several `tool_use` blocks in one turn. The executor, meaning the application code that operates the browser, runs them in order. It returns one `tool_result` per call in the next `user` message, each echoing `"toolset_name": "browser"`.

Any unanswered call causes the next request to be rejected. That includes calls skipped after a failure, which are answered with `is_error: true` and the exact text `Not executed: an earlier action in this turn failed.`